The `quote-build` skill in Anthropic's Claude for Manufacturing plugin covers the case where no planning or schedule export is available. Claude is told to put a stated lead time on the quote with an explicit caveat. The sample wording includes: "This has not been checked against current shop load — no schedule export was available. Confirm with scheduling before release." The omission must never be silent, because a quote with no date caveat reads as a date that was checked.